**Troubleshooting: a 400 error from a schema taken from an OpenAPI spec**

*Symptom.* A Python service copies a schema out of its OpenAPI spec and sends it to the Claude Messages API in `output_config.format`, to use structured outputs (the feature that holds Claude's response to a JSON schema). The API answers with a 400 error.

*Is the approach wrong?* No. Sending plain JSON is the intended route when a schema comes from an OpenAPI spec, a file or runtime code. The schema needs preparation first.

*Check 1: unsupported features.* A schema that uses JSON Schema features which structured outputs don't support gets a 400 error. Take those features out before sending.

*Check 2: foreign keywords.* An OpenAPI spec can carry keywords that JSON Schema doesn't define, and `nullable` is one of them. Strip these too. A property written as

```json
{"type": "string", "nullable": true}
```

loses its `nullable` key before it goes into the request.

*Check 3: `additionalProperties`.* Walk through the schema and confirm that each object, nested ones included, sets `additionalProperties` to `false`.

*A helper for constraints.* The Python SDK's `anthropic` package provides `transform_schema()`, which relocates constraints that the API doesn't support into field descriptions. You can give it a raw schema or a Pydantic model. It hands back the transformed schema and makes no request, which distinguishes it from `client.messages.parse()`. That makes it handy while debugging, because you can inspect the returned schema, adjust it by hand if needed, and only then place it under `schema` in `output_config.format`.